Ingrid's weather research group runs long simulation jobs, and their identity provider signs tokens that stay valid for 24 hours. She needs her Anthropic organization to allow tokens with that lifespan.

The limit lives on the federation issuer, the record of a trusted external OIDC provider, as `max_jwt_lifetime_seconds`. It is the maximum allowed spread from a token's `iat` (issued-at) claim to its `exp` (expiry) claim, and it ranges from 1 to 176400 seconds, or up to 49 hours. Ingrid sets 86400 through the Claude API's beta Update Federation Issuer endpoint:

```bash
curl https://api.anthropic.com/v1/organizations/federation_issuers/$FEDERATION_ISSUER_ID \
    -H 'Content-Type: application/json' \
    -H 'anthropic-version: 2026-10-21' \
    -H "Authorization: Bearer $ACCESS_TOKEN" \
    -d '{"max_jwt_lifetime_seconds": 86400}'
```

The bearer value must be an `org:admin` OAuth access token rather than an Admin API key. Assertions from the issuer have to carry both `iat` and `exp`, and one that is missing `iat` is rejected.